A junior developer named Tomás is building a small viewer that shows the wording of documents kept in Claude projects. He calls the Claude API compliance endpoint `GET /v1/compliance/apps/projects/documents/{document_id}/metadata` and gets a filename, a size and a hash back, but the text pane in his viewer stays empty. He assumes he has forgotten a parameter.

Nothing is missing from his request. The `/metadata` endpoint returns information about a project document and never includes the content body. The document text comes from the sibling compliance endpoint, which has the same path without the final segment:

```
GET /v1/compliance/apps/projects/documents/{document_id}
```

That endpoint returns the text in a `content` field. Tomás can keep the metadata call for his list of documents and call the sibling endpoint when a user opens one to read it.